Halfway through editing his allowlist, the developer of a tide-prediction API rereads the log. The Go astronomy module from `go.example.com` had downloaded fine, and only the checksum step failed.

No allowlist edit is needed. In a `limited` Claude Managed Agents (beta) sandbox, `proxy.golang.org` still returns versions it has already cached for modules whose host is outside Anthropic's well-known public list. In that case, only the lookup at `sum.golang.org` fails. The developer can skip both the `allowed_hosts` entry and `GOPRIVATE`, and have the agent run:

```bash
go env -w GONOSUMDB=go.example.com
```

`GONOSUMDB` stops Go from verifying the module against `sum.golang.org`, so it belongs only on trusted hosts. If the project also sets `GOPRIVATE` for some other module, every `GOPRIVATE` host must appear in `GONOSUMDB` too.